While folding a billing subagent, a prompt engineer at a gym franchise wanted to add several paragraphs of guidance to the main agent's system prompt, reasoning that only billing questions would be affected.

Anthropic's single-agent-loop skill, found in the single-agent-loop-kit repository, says otherwise: any edit to the main agent's prompt or tool list reaches every task. Each sentence and each tool definition is paid for on every call, whatever the task is about. Such an edit can also change how unrelated tasks are routed, meaning which agents they pass through.

Two instructions to Claude follow from this. It keeps edits to the main agent's prompt and tool list as small as the change allows, and it writes in `change.md` exactly what it edited there.